To cap spending on Claude's vulnerability scanning apart from other usage, set a separate spend limit for Claude Security, which is available in beta on Enterprise plans. To learn how much one particular project has cost so far this month, or on a given day, open that project's settings. Both the month-to-date figure and the daily figures appear there under Usage.